# Decision Guide: When `/policy-diff` Proceeds, Checks or Asks

The `/policy-diff` skill in the regulatory-legal plugin (anthropics/claude-for-legal on GitHub) compares a changed regulation with an organization's policies. Its instructions give Claude several decisions to make before any comparison.

**Are matter workspaces enabled?** Claude looks at `## Matter workspaces` in the practice-level CLAUDE.md.
- `Enabled` is `✗`, the default for in-house users: work from practice-level context and leave matters aside.
- Enabled, but no matter is active: ask which matter applies. The user can run `/regulatory-legal:matter-workspace switch <slug>` or say `practice-level`.
- Enabled with an active matter: load its `matter.md` for matter-specific context and overrides, and save outputs in `~/.claude/plugins/config/claude-for-legal/regulatory-legal/matters/<matter-slug>/`. Files from other matters stay unread unless `Cross-matter context` is `on`.

**Might the rule not be in force?** Three red flags raise the question:
- More than 30 days have gone by since the applicability or compliance date, and nothing confirms that it wasn't delayed.
- The rule is older than 12 months.
- It is a politically contentious final rule, since major rulemakings are frequently challenged.

Any of these sends Claude to a research MCP, web search if enabled, or the Federal Register docket to look for delays, stays, injunctions, rescission proposals, vacatur or amendments. A rule confirmed in force lets the diff go ahead.

**Is the text complete?** If it is partial or ambiguous and the indexed source lacks the fuller rule, Claude stops and asks instead of filling in from web search or model knowledge. The user may paste the full text, point to the primary source, authorize a web search whose results are tagged `[web search — verify]`, or stop. Accepting lower-confidence sources is a lawyer's decision.